**Data handling for the computer use tool**

The computer use tool is a client-side tool. Claude asks for actions such as a screenshot or a click, and your application carries them out in an environment that you control. Screenshots and files from a session are therefore captured and stored in your environment, not by Anthropic. Anthropic still processes the screenshot images and action requests in real time as part of each API call.

Because your application decides where and how this data is kept, computer use is eligible for zero data retention (ZDR). One qualifier goes with that status: restrictions apply to Covered Models. The tool is also eligible for HIPAA readiness.

| Item | Status for computer use |
| --- | --- |
| Zero data retention | Eligible, with restrictions for Covered Models |
| HIPAA | Eligible |

Both statuses attach to one endpoint, `/v1/messages`, when the request includes the `computer` toolset or tool. That endpoint is the Messages API, which is where computer use is offered, as available on some models and as beta on others. There is no Claude Managed Agents version of the tool to consider, since computer use is not available there.

The toolset form is declared with this single entry in the `tools` array of a request:

```json
{"type": "computer_toolset_20260801"}
```

That entry gives Claude 17 member tools, including `screenshot`, `left_click`, `type` and `zoom`, and every one of those calls is run by your own application.